Content that a Claude Enterprise organization added in November 2026 might not appear in search if the organization's own encryption key was set up in October 2026. The affected window runs from key setup to December 10, 2026, and it exists for organizations that added their key before that date. Content from the window can stay absent from results until its next update. This behavior belongs to customer-managed encryption keys (CMEK).